The MagicSchool Connector, which saves teaching materials from Claude into an educator's MagicSchool Resource Library, does not generate content with MagicSchool's systems. Its Claude marketplace listing, titled MagicSchool AI, states that the connector does not use Raina, MagicSchool tools or MagicSchool AI providers to generate content. Its role is to save new content that the user chooses to send.